When a request that carries a thinking budget comes back with a 400 from Opus 4.7 or later, Sonnet 5 or later, or Fable / Mythos 5, 5.1 or 5.2, the budget itself is a cause: these models no longer have that field. The replacement in the Anthropic Ruby SDK is adaptive thinking, `thinking: { type: "adaptive" }`. It is also the mode to choose on Opus 4.6 and Sonnet 4.6, which mark the field as deprecated rather than removed. The field to delete from the request is `budget_tokens`.